Guessing a flat price per request worked until the developer of a Claude-powered language-exchange chatbot began testing changes that altered reply length. Her cost estimates for each experiment no longer meant much.

In Claude's eval hill-climbing loop, where each round reruns a fixed eval after a change, the status table has two money columns, `$/run` and `spend`. Both come from `cost_usd`. When the full report viewer is on disk, it derives `cost_usd`. When it is absent, the value is computed from each result row's `model` × `usage`, meaning the model named on that row and the usage recorded for it. Because the calculation works row by row from recorded usage, a round with longer replies or a different model is priced from what it actually used. She can drop the flat estimate and read the two columns.